A question such as "What's the weather in SF and NYC, and what time is it there?" needs several separate lookups. Given a weather tool and a time tool, Claude 4 and later models by default request multiple tools in a single response when a task benefits from that. Any Claude model can be pushed further in this direction with targeted prompting, which increases the likelihood of multiple calls per response. The Claude API name for this behavior is parallel tool use, and the calls themselves are parallel tool calls.